**Deno user here. How do I import the Anthropic Bedrock SDK?**

Use an npm specifier, meaning the package name with `npm:` in front of it. The Anthropic SDK for AWS Bedrock, which provides access to the Claude API via AWS Bedrock from TypeScript and JavaScript, supports Deno v1.28.0 or higher with this import:

```js
import { AnthropicBedrock } from "npm:@anthropic-ai/bedrock-sdk";
```

Compare that with the usual form, which imports from `'@anthropic-ai/bedrock-sdk'` without the prefix. The class name, `AnthropicBedrock`, is the same in both. Check your Deno version first, because releases older than v1.28.0 are not among the library's supported runtimes.